# Threat model: what a hostile page gains from each optional browser member

With the browser use tool (`browser_toolset_20260801`), Claude acts on live webpages through an executor, the application code that performs each call in its own browser. Everything a page supplies is untrusted. Four member tools ship disabled, and the reasons fall into two groups.

| Member | Exposure | Control |
| --- | --- | --- |
| `file_upload` | Claude writes file paths while reading untrusted pages. Without restrictions, a malicious page can direct any file the executor can read to a site it controls. | Resolve each path, following symlinks and `..` segments, and accept only a dedicated, allowlisted upload directory. |
| `javascript_exec` | The code holds the page's full privileges: cookies, storage and same-origin requests. | Use credential-free sessions only, enforce the domain allowlist, distrust the returned value, and log the emitted code. |
| `read_console`, `read_network` | More page-controlled content reaches Claude. | Leave them off unless the task calls for the logs. |

**Actions.** `file_upload` and `javascript_exec` are off because they enlarge the set of things a manipulated page could make Claude do.

**Inputs.** `read_console` and `read_network` are off partly for the exposure above and partly for a practical reason: not every browser automation stack can supply those logs.

**A chained attack.** Suppose the upload allowlist points at the browser's download directory. A page can cause a download, and that file is then eligible for upload. The two directories have to be separate, and the upload directory holds only files meant for the task.

**Opting in.** Each member is enabled individually on the toolset entry, and only when the executor implements it and the task needs it:

```json
{
  "type": "browser_toolset_20260801",
  "configs": { "file_upload": { "enabled": true } }
}
```